**The sidebar at claude.ai/code**

The sidebar at claude.ai/code, the browser surface also called Claude Code on the web, lists your cloud sessions. A cloud session is a Claude Code session that runs on cloud infrastructure. From that list you can review the changes in a session, share it with teammates, archive it when the work is finished, or delete it. Cloud sessions are available on Pro, Max, Ultra, and Team plans, and to Enterprise users whose seat includes Claude Code.